Two things erase detail in a long agent run. A new session remembers nothing of what the last one did, and a long session that fills its context window gets its history summarized by Claude Code, with some loss. The anthropics/cwc-long-running-agents repository answers both by having the agent keep records on disk: one feature per session, structured notes in `PROGRESS.md` that are read before anything else after a restart, and commits at meaningful checkpoints so that `git log` backs up the notes. Work left uncommitted when the session ends is caught by `commit-on-stop.sh`. Together these form the agent-maintained handoff.